**Am I charged for thinking blocks that the fallback model can't use?**

*Claude Opus 5.6 thought for a long while over several turns, then refused. If those blocks ride along to `claude-opus-5`, do I pay for them or hit a validation error?*

Neither happens. When a model can't read a thinking block, the Claude API drops it, returns no error and doesn't bill it. That covers your case, because none of the permitted fallback models can read the thinking of the model that declined. Claude Opus 5 will answer without the reasoning that Claude Opus 5.6 produced. Don't pre-strip the blocks to save money if your own retry sends a fallback credit token, since removing them fails the token's match.